Amazon Bedrock supports Claude Managed Agents in beta, but file delivery there is an exception to the usual pattern. Sessions on Amazon Bedrock get their files without the Files API. The standard Managed Agents workflow, in which a file is uploaded through the Files API and then mounted in the session's sandbox by its file ID, therefore does not describe how a Bedrock session receives its input files.